A Claude Managed Agents agent on Amazon Bedrock stores at most 16 key-value pairs of metadata, with keys up to 64 characters and values up to 512 characters. Those pairs are edited key by key: a string value adds the key or replaces its value, while a null value removes that key. The edits travel in the `metadata` field of a beta Update Agent request, and a request without that field leaves the pairs untouched. Null belongs on individual keys, never on the whole field. This body deletes `foo`:

```json
{"metadata": {"foo": null}}
```